An engineering director at a retailer wants merchandisers and store staff to submit software ideas directly, and she asks what has to be in place first.

Anthropic's AI-native SDLC playbook has people capture an idea as intent.md, a Markdown proto-spec produced by brainstorming with Claude. The practice has no prerequisites, but it depends on three pieces of infrastructure:

1. **Claude access for people who are not engineers**, through claude.ai or Cowork, so that a merchandiser can do the brainstorming.
2. **An agreed intent.md template**, which Claude uses when it writes up the result.
3. **A shared, version-controlled home for intent**, where the files are committed and which the product owner watches.

The director's checklist is therefore to give staff claude.ai or Cowork, settle on the template, and create a home that her product owner monitors.